**Q: Pretraining, fine-tuning, RLHF: I use these as rough synonyms for "training." My reviewer says that's sloppy. Where does each one fit?**

They are separate stages with separate jobs. Pretraining comes first: it is the initial training of a language model on a large corpus of unlabeled text. Fine-tuning and RLHF (reinforcement learning from human feedback) come afterwards and work on the model that pretraining produced, refining it so that it becomes more useful across a wide range of tasks. Fine-tuning means further training on additional data, and RLHF trains the model to behave in ways consistent with human preferences. Claude went through this sequence: it is based on a large language model that was pretrained, then fine-tuned and trained using RLHF.